While a test run is in progress, the user asks for a changelog update and the application has a token budget reminder to deliver. On Claude Sonnet 5.5 and Claude Haiku 5.5, these two pieces of text must never share a block in the Claude Messages API request. The changelog request is the user's own input, so it becomes a `text` block following the last `tool_result` in the `user` message. The budget reminder is an application notice, so it becomes a `role: "system"` message placed after that `user` message.